**Decision guide: does Resumable Messages fit, and can you use it?**

Resumable Messages is a beta feature of Claude Platform that continues a long response in a later request by means of a resumption token. Three questions settle whether to adopt it.

**Is the problem one it solves?** Choose it if a turn produces more output than fits in one request, if a turn takes longer than one request permits, or if your long responses end mid-sentence or mid-tool-call. A workload of brief answers is a poor match, because the feature targets long responses and a short response might receive no token.

**Is your model supported?** The supported model IDs, by family, are:

- Fable: `claude-fable-5-2`, `claude-fable-5-1`, `claude-fable-5`
- Mythos: `claude-mythos-5-2`, `claude-mythos-5-1`, `claude-mythos-5`
- Opus: `claude-opus-5-6`, `claude-opus-5-5`, `claude-opus-5`, `claude-opus-4-8`
- Sonnet: `claude-sonnet-5-6`, `claude-sonnet-5-5`, `claude-sonnet-5`
- Haiku: `claude-haiku-5-5`

**Is your platform covered?** Every platform below offers the feature in beta, and two carry restrictions.

| Platform | Restriction |
|---|---|
| Claude API | |
| Amazon Bedrock | Not available in AWS GovCloud |
| Amazon Bedrock (bedrock-runtime) | InvokeModel only, not Converse; not available in AWS GovCloud |
| Claude Platform on AWS | |
| Claude Models on Google Cloud (Anthropic managed) | |
| Claude Models on Google Cloud (Google managed) | |
| Microsoft Foundry | |

An application on bedrock-runtime that calls Converse, for instance, cannot use Resumable Messages through that operation and has to go through InvokeModel.